Three services touch the message history of an insurance-quote assistant on Claude Fable 5.1, and each owner says theirs isn't the one altering old turns. They hope the Claude API will name the culprit.

It won't. Preserved thinking requires that the conversation before a replayed `thinking` block stays as it was, and it reports violations in three ways: `input_transformations` in the response body, the `anthropic-thinking-prefix-mismatch` header, and the 400 text in `error` mode. None of them identifies a line of application code.

The team combines three steps. The header's `pattern` and `changed_validated` fields tell them where in the request to look, though the header is unpublished, may stop without notice and can't be depended on. A diff of consecutive requests with `prefix_diff.py` shows what changed there. A scan of the codebase then shows which service wrote that edit.